A city parks department has twelve years of bench and playground inspection notes to sort into categories. The results can wait, so the developer wants to hand over the whole pile and collect the answers later.

Batch processing at `/v1/messages/batches` in the Claude API suits this asynchronous work. Because the work is asynchronous, it requires storage, and batch data is retained for 29 days. For that reason batch processing is not eligible for zero data retention (Legacy ZDR or the beta Enterprise Frontier Safeguards arrangement, EFS ZDR) or for HIPAA readiness.

Availability has an exception too. Under EFS ZDR, or with Anthropic Human Review turned off, the Batch API refuses new batches for some organizations. Standard calls to `/v1/messages` are eligible for both ZDR and HIPAA readiness, so the developer can send the notes as ordinary requests when batches are refused.